**Still on `claude-opus-4-6` and `claude-sonnet-4-6` here. Do we need a newer model before we can run requests with no thinking?**

You don't. Both of those models support turning off thinking, which is a stable feature of Claude Platform. The supported models, by family, are:

- Opus: `claude-opus-5`, `claude-opus-4-8`, `claude-opus-4-7`, `claude-opus-4-6`, `claude-opus-4-5-20251101`
- Sonnet: `claude-sonnet-5-5`, `claude-sonnet-5`, `claude-sonnet-4-6`
- Haiku: `claude-haiku-5-5`, `claude-haiku-4-5-20251001`

If you upgrade later, check the `thinking` type that the new model expects. Claude Sonnet 5.5 takes `between_tools`, while Claude Opus 5 and Claude Haiku 5.5 take `disabled`, and on those three models effort has to be `high` or lower. Claude Sonnet 5.6 isn't on the list, because it always thinks.